**The Test users list**

**Test users** is the list that matters for linking while a Claude Platform OAuth app isn't live. In linked billing (beta), a person missing from that list can't link such an app. When they click the button that returns to the app, its redirect URI receives `error=access_denied`. There are two fixes, both on the developer's side: add the person as a test user, or publish the app.